A doctoral student uses a Python script to discuss papers with Claude. She copies useful conclusions into a text file by hand and pastes them back the next morning. A folder beside her thesis that Claude maintains itself would be enough.

The memory tool gives Claude files that persist across conversations, and it normally needs a handler that performs the file operations. For local disk, that handler is already written: `BetaLocalFilesystemMemoryTool` ships in the Python and TypeScript SDKs.

```python
from anthropic.tools import BetaLocalFilesystemMemoryTool

memory = BetaLocalFilesystemMemoryTool(base_path="./memory")
```

`base_path` names the storage directory. She passes the object as `tools=[memory]` to `client.beta.messages.tool_runner`, which is in the SDK's beta namespace even though the memory tool needs no beta header. For storage other than local files, such as a database, Python code subclasses `BetaAbstractMemoryTool` instead.